Finding topics where rivals rank and the user doesn't calls for a content gap analysis. Problems with crawlability, speed, structured data or infrastructure call for a technical SEO (search engine optimization) check. Head-to-head benchmarking against specific rivals is a competitor SEO comparison, and keyword research identifies keyword opportunities for a topic or domain. With no type chosen, a full site audit runs. These five options are the audit types of `/seo-audit` in the Marketing plugin of Anthropic's anthropics/knowledge-work-plugins repository.